A developer who once submitted a plugin through the earlier Claude Console form may be blocked when submitting the same repository and folder at claude.ai/directory/manage. While the Console submission has been neither withdrawn nor moved, selecting **Submit for review** in the directory's developer portal can fail with **Already submitted by another organization**. Selecting **Withdraw** in the Console, or emailing `directory@anthropic.com` when no such button exists, deals with the old submission.